**`cloud credentials` lines in the egress check**

The `cloud credentials` lines of `egress-check.sh` report whether a self-hosted runner can connect to cloud credential addresses, such as `169.254.169.254`, on port 80. The script verifies the runner egress rule for Claude Code's self-hosted Agent Proxy, which is in public beta. Normally every line should start with `PASS` under the rule. If a cloud control covers metadata, however, one of these lines can print `FAIL`. In that case, check instead that no credentials or token come back.